To record search activity per request, code that already reads token counts from a Claude Messages API response can look one level deeper in the same `usage` object. Next to fields such as `input_tokens` and `cache_read_input_tokens` sits a nested object for server tool use:

```json
{
  "usage": {
    "input_tokens": 105,
    "output_tokens": 6039,
    "cache_read_input_tokens": 7123,
    "cache_creation_input_tokens": 7345,
    "server_tool_use": {
      "web_search_requests": 1
    }
  }
}
```

The count of searches made by the web search tool is the value at `web_search_requests`, within `server_tool_use`.